**`pending` and `rejected` in `programs.cyber.status`**

`programs.cyber.status` is a user profile's overall status in Anthropic's Cyber Verification Program, returned on the Claude API's beta `BetaUserProfile` object when no user-profiles beta header is sent. When nothing is `active`, `pending` has two possible meanings: an application or enrollment is under review, or what Anthropic approved does not yet apply to this profile. `rejected` means that the application or enrollment was declined.